Every developer who joins Dmitri's mobile app repository gets a message from him explaining how to add the team's Claude Code plugin catalog. People miss it, and he repeats himself.

Claude Code can register a plugin marketplace at project scope, so the setup travels with the repository. Dmitri runs this once from his shell, inside that repository:

```bash
claude plugin marketplace add your-org/your-marketplace --scope project
```

The command writes `.claude/settings.json`, and Dmitri commits that file. Afterwards, Claude Code registers the marketplace for everyone who works in the repository, on one condition: each teammate has to trust the folder. This is the shell form of the command, starting with `claude plugin`, whereas `/plugin marketplace add` is what a user types inside a Claude Code session.